**Q: After months of testing, I've lost track of what I've uploaded for Claude. Can I see what's stored and clean it out?**

Yes. Alongside uploading, downloading, and referencing a `file_id` in Messages requests, the Claude Files API has three operations for managing stored files: list, retrieve, and delete. List your files to see what has accumulated, retrieve a particular one, and delete the ones you no longer need. Cleanup is worth doing, since files are retained until they are explicitly deleted or reach their configured expiration. One limit applies while you tidy up: only files created by skills or the code execution tool can be downloaded, so your own uploads can't be downloaded before you delete them.